**A successful request isn't proof of HIPAA coverage**

On `/v1/messages`, an organization with HIPAA readiness can include one of Claude's client-side tools, get a normal response, and still be outside coverage. That tool is browser use, added with the `browser` toolset, so protected health information (PHI) shouldn't go through it. Its counterpart keeps screenshots and files in the customer's own environment and does qualify for HIPAA: computer use, added with the `computer` toolset or tool. For zero data retention (Legacy ZDR or Enterprise Frontier Safeguards ZDR, in beta), the two tools are both marked "Yes."